"Sort out tonight's league standings" is the whole prompt that a bowling alley sends its desktop agent each evening. Some nights the standings come out right, and on others the agent wanders through the wrong menus of the scoring program.

Two prompting practices for Claude's computer use tool apply, with a model such as Claude Opus 5.5. The first is to specify a well-defined task and give explicit instructions for each step: open the league menu, choose tonight's date, recalculate, export the sheet, save it in the standings folder.

The second fits because the job repeats. For repeatable tasks or UI interactions, include example screenshots and tool calls of successful outcomes in the prompt. The alley can take a night that went well and add its captures of the league menu and export dialog, along with the `tool_use` calls that worked on them.